**What can I send right after a turn that ends in a server tool result?**

*Terse version: last `assistant` turn is paused on a server tool result. Allowed contents for a `system` message next?*

Only `text` blocks. In the Claude Messages API, an `assistant` turn ending in a server tool result is a paused turn, and a mid-conversation `role: "system"` message with text instructions may follow it directly. The same slot refuses `tool_addition` and `tool_removal` blocks, which make up mid-conversation tool changes (a beta feature for altering available tools without editing `tools`).

To change tools, wait one step. Resume the paused turn first, and put the addition or removal in the next `system` message, positioned under the usual rules, such as directly after a `user` turn.